A prompt that asked Claude Opus 5.5 for a recommendation in under 200 words got a visible answer of roughly 400–480 tokens whichever effort level the Claude API request used. Total output still varied widely, from 468–495 tokens at `low` to 3,352–6,835 at `max`. With the reply's length fixed by the prompt in Anthropic's three-run sweep, the part of the output that made up the gap was thinking tokens.